# Practice Lab: Revising Three Prompts for Current Claude Models

Prompts written for earlier Claude generations usually need edits in two directions. Some text has to be added, namely an exact description of the wanted output and explicit requests for features. Other text has to be cut back, namely anti-laziness instructions, which pushed older models toward more thoroughness or heavier tool use. Decide which direction each prompt needs before reading the solution.

**Exercise 1**

```text
Create an analytics dashboard
```

*Solution: add.* Append modifiers, which are words that ask for more quality and detail and can improve Claude's output:

```text
Create an analytics dashboard. Include as many relevant features and interactions as possible. Go beyond the basics to create a fully-featured implementation.
```

**Exercise 2**

The author hopes for a lively page with movement and clickable parts.

```text
Build a page that shows our museum's opening hours.
```

*Solution: add.* With current Claude models, ask for animations and interactive elements outright whenever you want them:

```text
Build a page that shows our museum's opening hours. Animate the
change between days, and add a day picker that visitors can click.
```

**Exercise 3**

This system prompt is headed for a Claude 4.6 model.

```text
Be exhaustive. Call your search tool at every opportunity.
```

*Solution: cut back.* Claude 4.6 models are more proactive than their predecessors and might overtrigger on instructions like these, which only previous models needed. Tone the guidance down and state the behavior you want:

```text
Use the search tool when a question depends on information you don't have.
```